A proof that feels too short may rest on a key step that is false in general. The way to test it is to restate that step as a fully general lemma, not one tailored to the objects at hand, and then look for a 2×2 counterexample that breaks the lemma. The math-olympiad plugin's verifier_patterns.md, written for a verifier with no tools and only reasoning, numbers this check Pattern 40 and names it "One-line-proof-too-clean".